**How to add a prompt to a Python MCP server**

A prompt in the Model Context Protocol (MCP) is a pre-written instruction template that a server offers to its clients. These steps add one named `format` to a Python document server whose server object is called `mcp`. The server's setup and other imports are omitted.

1. Import the base module, which supplies the message types `base.Message` and `base.UserMessage`.
2. Put `@mcp.prompt(name=..., description=...)` above a function. The decorator pattern is similar to the one that tools and resources use.
3. Declare the argument and describe it with `Field(description=...)`.
4. Write the prompt text as an f-string so that the argument's value is inserted, then return the text as one user message inside a list.

```python
from mcp.server.fastmcp.prompts import base

@mcp.prompt(
    name="format",
    description="Rewrites the contents of the document in Markdown format."
)
def format_document(
    doc_id: str = Field(description="Id of the document to format")
) -> list[base.Message]:
    prompt = f"""
Your goal is to reformat a document to be written with markdown syntax.

The id of the document you need to reformat is:

{doc_id}
"""
    return [base.UserMessage(prompt)]
```

The prompt's name, `format`, comes from the decorator and differs from the function's name, `format_document`. The placeholder `{doc_id}` is replaced with whatever ID the caller supplies.

5. Try the prompt in the MCP Inspector. Navigate to the Prompts tab, select `format`, and provide the required parameter, for example `outlook.pdf` as `doc_id`.